**`ListenerConfig`**

`ListenerConfig` is the TypeScript type of the configuration that each listener (an event-driven script) exports in the email-agent demo of Anthropic's claude-agent-sdk-demos repository. Four fields are required: `id` is a unique identifier, `name` is a human-readable name, `enabled` is a boolean saying whether the listener is active, and `event` is the `EventType` to listen for. The fifth field, `description`, is optional.

```typescript
export interface ListenerConfig {
  id: string;
  name: string;
  description?: string;
  enabled: boolean;
  event: EventType;
}
```